Because creating a Claude Tag Bundle through the Claude API is a beta feature, each request has to send a specific beta value. A Bundle is a named set of access for Claude in a Slack channel or workspace, and it is created with `POST /v1/organizations/claude_tag/bundles`. The value that this Create Bundle request must send is `experimental-claude-tag-2026-10-21`, and the header that holds it is `anthropic-beta`.